**Q: A colleague told me to always type "Bearer " before the token when adding a custom connector in Claude. My dialog has a "Send as" menu, though. Do I still type it?**

Not if you choose **Authorization: Bearer** under **Send as**. With that option, Claude adds the `Bearer ` scheme itself, so you enter the key alone. Your colleague's advice fits a different form of the **Add custom connector** dialog: under **Request headers**, Claude sends the value exactly as entered, and there you do type `Bearer ` and a space before the token. **Send as** is the setting for choosing which header carries your API key to the MCP server. For Basic authentication, select **Authorization (no prefix)** instead.